A timing middleware becomes the inner layer when an Anthropic SDK client registers it behind a logging middleware. Middleware code placed ahead of `call_next(request)` is "before" code, and code placed behind it is "after" code. This Python client prints the four lines in the numbered order on each attempt to send a request.

```python
from anthropic import Anthropic

def logging_middleware(request, call_next):
    print("1. logging before")
    response = call_next(request)
    print("4. logging after")
    return response

def timing_middleware(request, call_next):
    print("2. timing before")
    response = call_next(request)
    print("3. timing after")
    return response

client = Anthropic(middleware=[logging_middleware, timing_middleware])
```